Ideas for future studies can come from analyses that a trial was never powered to support. Biomarker levels may be correlated with efficacy endpoints using Pearson or Spearman methods and scatter plots. Responders may be counted, and trajectories may be modeled longitudinally with mixed models for repeated measures or growth curves. Dose-response analysis applies only with multiple dose levels, post-hoc subgroups must be clearly labeled, and exploratory endpoints are also covered. None of this is adjusted for multiplicity, so false positives are an acknowledged risk and caution is required. Anthropic's clinical-trial-protocol skill (life-sciences repository) collects it in section 9.4.9, Exploratory Analyses.